Ninety-seven patches against 1,596 disclosures: that was the count, as of May 22, 2026, for vulnerabilities found by scanning open source software, with the patched figure limited to what the discloser knew of. The discrepancy was presented to illustrate how far fixing lagged behind finding. The numbers come from Anthropic's own open source scanning and appear in its guide "Using LLMs to secure source code" of May 27, 2026.